**Runway Dev: what the plugin contains**

Runway Dev is a plugin listed in the Claude marketplace. Its listing describes its purpose as helping developers integrate video, image and audio generation into their apps through Runway's API, with models that come from Runway and from other providers. The plugin has two parts, an MCP connection and a set of skills, and they do different jobs.

The Runway Dev MCP is the part that connects to the developer's Runway Dev account. Once it is connected, a coding agent can do four kinds of work. It can inspect the models that the project can use, including their input limits and prices. It can manage Model Router configurations and live-avatar resources. It can inspect the task-routing decisions that have been recorded. It can also read the error details that are available for a task.

The skills supply guidance instead of account access. They cover how to use the official SDKs and how to integrate five things: models, Model Routers, Recipes, Workflows and live avatars.

The listing also states the plugin's limitations. Runway Dev provides integration guidance and account-management tools, and the media generation itself runs through the Runway API in the developer's own application. A video, image or audio clip therefore comes from the code that the developer ships. Access to project resources requires a Runway Dev account.